A 400 error after switching to Claude Opus 5.6 can come from `thinking: {"type": "disabled"}`, which the model rejects whatever the effort level. The fix is to leave the `thinking` field out of the request. A change in thinking volume after the switch points to the effort parameter, which should be tested again. Levels think differently than on Claude Opus 5.5, and the default sits a step lower than on Claude Opus 5 and older Opus models.